In a bike-share support bot, broken JSON occasionally arrives for the refund tool while streaming. The developer's plan is to send Claude an error result for that call, but the catch block has no call ID to attach it to.

No such ID is available. A tool result marked `is_error` answers a specific call through its `tool_use_id`. When streamed tool-input JSON is unparseable in the Claude TypeScript SDK's beta tool runner, the `tool_use` block never completed, so there is no `tool_use_id` to reply to. The `for await` loop rejects instead, and the turn must be re-issued.

Inside the catch block, rethrow API errors, give up after a few consecutive failures, and otherwise build a new runner. The failed turn was never appended to `runner.params`.

```typescript
if (err instanceof Anthropic.APIError || attempt >= 2) throw err;
runner = client.beta.messages.toolRunner({ ...runner.params });
```